"Work in public and give agents broad context" is a key takeaway of Claude Academy's course "Building Effective Human-Agent Teams." It tells a team of people and AI agents to keep its work where agents can reach it. The reasoning is that, for an agent, information has to be both written down and accessible; otherwise it doesn't exist.